Working with Zoom's Real-Time Media Streams (RTMS) from Node.js, Python or Go is the job of a cross-platform wrapper that Zoom publishes at github.com/zoom/rtms. For C++, Zoom has a separate RTMS SDK, librtmsdk, in the `rtms-sdk-cpp` repository. Both appear among the official RTMS repositories curated by the partner-built Zoom plugin for Claude in Anthropic's `knowledge-work-plugins` repository, where the Node.js, Python and Go wrapper is listed as `zoom-rtms`.